**Q: My converter tool only knows certain unit pairs. If someone asks for one it lacks, is returning the text "unsupported" enough?**

Mark the result as an error too. A Claude Agent SDK custom tool handler can return a descriptive text message together with `isError: true` in TypeScript or `"is_error": True` in Python. The flag identifies the call as failed, so Claude can tell the user what went wrong instead of treating the message as a normal result.

In this Python handler fragment, `fn` holds the conversion function that was looked up, and it is `None` when the pair isn't known:

```python
if not fn:
    return {
        "content": [
            {
                "type": "text",
                "text": f"Unsupported conversion: {args['from_unit']} to {args['to_unit']}",
            }
        ],
        "is_error": True,
    }
```

The agent loop continues after an error result.